**Outbound web identity federation** is a setting in the AWS console under IAM > Account settings. It applies to the whole AWS account and starts out disabled. Turning it on is the first AWS step when Workload Identity Federation (WIF) to the Claude API uses the STS `GetWebIdentityToken` API. While the flag stays off, those calls fail with `OutboundWebIdentityFederationDisabledException`.